**Fields of the HR Plugin's `settings.local.json` template**

The `settings.local.json` template for Anthropic's HR Plugin personalizes the plugin with three top-level fields, `company`, `headquarters` and `employeeCount`, and two objects. The `benefits` object holds `healthInsurance`, `pto` and `parentalLeave`. The `compensation` object holds `currency`, `equityType` and `vestingSchedule`. The template appears below with its sample values.

```json
{
  "company": "Your Company",
  "headquarters": "City, State",
  "employeeCount": 500,
  "benefits": {
    "healthInsurance": "Provider Name",
    "pto": "Unlimited / X days",
    "parentalLeave": "X weeks"
  },
  "compensation": {
    "currency": "USD",
    "equityType": "RSU / Options",
    "vestingSchedule": "4 years, 1 year cliff"
  }
}
```